**Does the `write` tool have a different set of permission policy options from `web_search` in the `anthropic_beta_bedrock_agent` data source? I figured it would.**

It doesn't; the two have the same shape. In the Anthropic Terraform provider, `anthropic_beta_bedrock_agent` reads a Managed Agents agent on Amazon Bedrock, and `permission_policy` is the permission policy for tool execution. Both `tools.agent_toolset_20260401.configs.web_search.permission_policy` and `tools.agent_toolset_20260401.configs.write.permission_policy` contain three read-only nested attributes: `always_allow`, `always_ask` and `auto`. Each tool config has its own `permission_policy` block, so the policy for `web_search` and the policy for `write` are read from separate paths, even though the attribute names inside them match.